Teams running Claude on Microsoft Foundry, on Google Cloud (either the Google managed or the Anthropic managed offering), on Claude Platform on AWS, on Amazon Bedrock including bedrock-runtime, or on the Claude API itself can all get citations to their own documents from a stable feature. Zero data retention (ZDR) eligibility comes with it, subject to restrictions for Covered Models. The feature is search results, sent as `search_result` content blocks.